Noor, who leads product at an online bookshop, had a half-formed idea about subscription boxes and nobody free to poke holes in it. She wanted a sparring partner that would widen the options and test her reasoning.

The `/brainstorm` command in Anthropic's Product Management plugin is meant for that conversation. It brainstorms a product idea, a problem space or a strategic question with a thinking partner. The command supports divergent ideation, assumption testing and strategy exploration, and it draws on frameworks such as How Might We, Jobs-to-be-Done, First Principles and Opportunity Solution Trees. The plugin's own example puts the question straight after the command, so Noor could write:

```
/brainstorm Should we offer subscription boxes?
```

Her question could equally be a broad problem space, such as why repeat purchases lag, or a strategic choice about which readers to serve.